An investor analyzing a fix-and-flip, a wholesale deal, a BRRRR deal or a buy-and-hold rental can run the matching calculator from inside Claude, and the same holds for a rehab estimate, a mortgage payment or the 70% rule. All seven come from the BiggerPockets plugin in the Claude marketplace, which offers the calculators found on BiggerPockets.com. Only users with BiggerPockets Pro or an active free Pro trial can run them.